To give the onboarding example a thread of its own in CAISey, CAIS's assistant, Anthropic's Claude for Financial Advisors plugin instructs Claude to make the call without a `session_id`. The wording is fixed and must not be paraphrased: "What is an interval fund, and how do its repurchase windows work?" Claude is told to send that exact text through the `ask_caisey` tool.